"Reproducible over time" is a harness check in the audit checklist of Anthropic's eval-audit-and-sweep skill. It has Claude confirm three things: dependency versions are pinned, the task set is versioned (so that "v3 scored X" is a stable claim), and the environment is containerised or otherwise specified. The checklist warns that with unpinned dependencies, today's number and next month's number are not comparable even on the same model.